**Sealed Safety Data storage** is one of two storage settings for a workspace on the **Enterprise Frontier Safeguards** card, the other being **Safety Case and Transcript storage**. It sets where Anthropic sends Sealed Safety Data: prompts, responses, and model reasoning encrypted in Anthropic's format. The setting is required, and your own storage is the only thing it offers. Enterprise Frontier Safeguards is in beta.